A vault qualifies for Claude's customer-managed encryption keys (CMEK) on Azure when RBAC authorization and purge protection are on (`rbac` and `purge` are `true`) and public network access is enabled (`pub` is `"Enabled"`; private endpoints are unsupported). Its default network action (`net`) is either `"Allow"` or `"Deny"` with Anthropic's outbound IP addresses in `ipRules`. AES keys also demand a `sku` of `"premium"`. One `az keyvault show` call returns all of these, plus the `uri` and `tenantId` you should copy:

```bash
az keyvault show --name <your-vault-name> \
  --query "{sku:properties.sku.name, rbac:properties.enableRbacAuthorization, purge:properties.enablePurgeProtection, pub:properties.publicNetworkAccess, net:properties.networkAcls.defaultAction, ipRules:properties.networkAcls.ipRules, uri:properties.vaultUri, tenantId:properties.tenantId}"
```